**Forum answer: "I decorated my tool with `@beta_async_tool`, but Claude still sits idle during my build"**

*Question.* My Python agent calls `claude-opus-5-6` through the Claude Messages API with `AsyncAnthropic`. The `build` tool takes several minutes, and Claude does nothing until it finishes. I thought async tools fixed this.

*Answer.* Two different things share a word here. `AsyncAnthropic` and `@beta_async_tool` concern async functions in your Python code. The Messages API feature called async tools is unrelated to them: it means delivering a slow tool's result later in the conversation.

The idle time that you see is ordinary tool use. Claude receives no result from a turn until the slowest call of that turn has returned, so the build holds back everything else.

The fix has two parts. First, add the wait tool next to your own tools. Claude calls it when it has nothing left to do or say until a result arrives, and your application answers that call.

```json
{ "type": "wait_20261101", "name": "wait" }
```

Second, change how you answer the `build` call. Leave the tool's definition alone, because the answer is what makes a call async. Reply immediately with a block like this:

```json
{ "type": "tool_result", "tool_use_id": "toolu_01", "content": "Build started.", "status": "running" }
```

When the build ends, send a second block with the same `tool_use_id` and without the running status:

```json
{ "type": "tool_result", "tool_use_id": "toolu_01", "content": "Build succeeded." }
```

One call therefore gets two results, a prompt one and a late one. The feature has no beta header of its own, so there is none to add for it.